Bowlers' names go into a lane-scoring program at an alley where `claude-opus-5-6` runs the front desk computer. After some clicks a side panel opens, and the developer wants to tell Claude so in a few words. She has been considering stamping the note onto the next screen image.

The computer toolset in the Claude Python and TypeScript SDKs (beta) has a simpler channel. The driver is the class she writes to operate the desktop. When one of its tools, such as `left_click`, returns nothing, Claude reads a short confirmation like `Clicked.`. The tool can instead return one line of text, for example "League panel opened". Claude then reads the confirmation first and her line after it, in a text block of its own.

This option covers every tool except `screenshot`, `zoom`, and `cursor_position`, which return their own result types.